The maker of a flight-simulator add-on has a long aircraft manual full of cockpit diagrams. Its support bot picks a few paragraphs by keyword, drops the pictures and often misses the relevant procedure. Sending everything seemed too slow.

Claude prompt caching is suited to large static context. Complete long-form material, including images, can go into the prompt without increasing response latency. Embedding an entire document and letting users ask it questions works for books, papers, documentation, podcast transcripts and other long-form content. So the whole manual can sit at the start of the prompt, with `cache_control` on its last block on the Messages API and each pilot's question after it. Its text and images must be identical on every call.

The studio's coding assistant can use the same approach. Keeping relevant sections or a summarized version of the code base in the prompt improves auto-complete and code base Q&A.